**Q: Writing a self-hosted sandbox worker for Claude Models on Google Cloud (Anthropic managed). Where does the environment key go, and can sessions use memory stores?**

There is no environment key in this setup. On Claude Models on Google Cloud (Anthropic managed), where self-hosted sandboxes are in beta, the worker authenticates with Google Cloud credentials.

Memory stores are a no: sessions that run in a self-hosted sandbox on this platform can't use them. An agent design that combines self-hosted sandboxes with memory stores has to change before it runs here.

You also write the worker yourself against the Environments Work endpoints, because `ant beta:worker` and the SDK worker helpers aren't supported on this platform.